**Q: I get why buyers would use Claude Marketplace, but what's in it for the vendors selling there?**

Anthropic names two benefits for sellers like Snowflake and Vercel. Claude Marketplace is a way to reach customers who already build on Claude, and it lets sellers offer those customers who hold an Anthropic commitment a faster way to buy, since part of that commitment can go toward the partner's tools without a new budget request. In Anthropic's September 23, 2026 article, Zack Ciesinski, Head of Product Partnerships at Vercel, said the marketplace "enables customers like CodeRabbit to quickly procure Vercel's Agentic Infrastructure and scale their platform." Spending a commitment this way was in limited preview at that date.